**Do subagents need their own async setting?**

*Do I enable async tools per subagent in Claude Managed Agents, or once? Also wondering about workflow runs and the advisor.*

Once, on the session. The `async_tools` value that you set at session creation, which lets the agent continue while tool calls run, applies to these threads:

- the primary thread
- subagents
- the threads of workflow runs

Waiting calls from those threads reach the session stream as they come, so your client sees them there.

Two kinds of thread fall outside the setting: an advisor's thread and an outcome evaluation's thread. Enabling async tools on the session doesn't cover either of them.